To check a Zoom Meeting SDK Web integration before deep debugging, a developer begins by confirming the integration surface, then the required credentials, then the lifecycle order. Next come event and state handling, followed by cleanup and upgrade posture. Only after those five confirmations does the developer run quick probes and apply a fast decision tree, with documentation checkpoints listed last. This sequence is the outline of `RUNBOOK.md`, the Meeting SDK Web 5-Minute Preflight Runbook in the Zoom plugin for Claude.